**Inference works, but fast mode shows a connectivity error**

A developer using Claude Code through an LLM gateway may find that normal inference succeeds while fast mode complains about connectivity. That combination can arise when the network forbids direct outbound traffic to `api.anthropic.com`. Inference reaches the upstream by way of the gateway, but two checks bypass it and contact that host themselves: the check for fast mode availability and the domain safety check for WebFetch.